An enablement trainer at a medical equipment distributor is building an onboarding course. She has recordings from every rep, strong and average, and has to decide what to listen for.

Tribe AI's Brand Voice plugin for Claude Cowork answers this in its discover-brand skill, in the tips for Gong sales calls. The skill advises focusing on successful calls, because they represent brand voice that works. It suggests comparing the language of top performers with the language of average performers, and looking for consistent opening lines and closing patterns. It also says to note the language reps use to handle objections, since that reveals brand positioning under pressure. Following these tips, the trainer would begin with the successful calls, set the two groups' wording side by side, and write down openings, closings and replies to pushback.